Subtracting the inflation breakeven from the nominal swap rate gives the real swap rate. The partner-built LSEG plugin for Claude applies this subtraction tenor by tenor so that the swap curve can be read in real terms. Its `/analyze-swap-curve` command directs Claude to fetch the breakevens for the chosen currency from an LSEG tool in two stages, a search followed by a calculation. The tool in question is `inflation_curve`.